"Doesn't Anthropic block sketchy sites for us?" asks the product lead of a wedding venue availability checker, whose agent needs about ten venue websites.

It doesn't. With the browser toolset in the Claude Python and TypeScript SDKs (beta), the SDK checks no URL unless you give it a URL policy, and the Claude API doesn't filter the URLs Claude opens.

A URL policy is a function passed to your driver, the class that operates the browser, as `url_policy` in Python or `urlPolicy` in TypeScript. The SDK calls it before `navigate` runs. Write it to refuse every `navigate` URL the task doesn't need, which here means anything outside those venues.

Its reach is narrow. The policy sees only the URL in each `navigate` call and isn't a network control, so clicked links and redirects need request interception in the driver and egress rules on the container.